Version 2.3.0 is the cutoff for three SDKs on Claude Models on Google Cloud (Anthropic managed), and each misbehaves differently below it. Ruby raises `NotImplementedError`, Go has nothing but `client.Beta.UserProfiles`, and Python addresses the workspace URL and fails. That wrong-URL failure also occurs in Java below 3.3.0, PHP below 1.3.0, TypeScript `@anthropic-ai/google-cloud-sdk` below 1.1.1 and C# `Anthropic.GoogleCloud` below 1.0.1. All of these thresholds concern calls to user profiles on that platform.